# Troubleshooting: Claude Code on cloud providers and behind gateways

These entries cover behavior that Claude Code 2.1.304 (October 19, 2026) changed for sessions on cloud providers, behind gateways, or with telemetry off. Check your version first:

```bash
claude --version
```

**Tool search is active behind my gateway, and I didn't enable it.**
That release made tool search the default whenever a custom `ANTHROPIC_BASE_URL` is set. A fallback came with the change: when the gateway answers with a 400 or a 422, Claude Code retries the request without tool search.

**I want auto mode to understand my environment, but I'm on Bedrock.**
Run `/auto-mode-setup`. Auto mode is one of Claude Code's permission modes, and this guided setup teaches it about your environment by reading your project and your recent sessions. Version 2.1.304 made the command available on Bedrock, Vertex, Foundry and the Claude apps gateway, and in sessions with telemetry disabled.

**A mod's drawing doesn't show in the VS Code chat panel.**
Mods are extensions that hook into Claude Code events and can draw in the interface. Drawing in the chat panel arrived in 2.1.304 for sessions on Amazon Bedrock, Google Vertex AI and Microsoft Foundry, sessions behind an LLM gateway, and sessions with telemetry turned off. If you work in one of those setups on an earlier version, update.

**The `/claude-api` skill runs `ant` commands on Claude Platform on AWS.**
This is intended. Before the update, the skill fell back to the SDK or curl on Claude Platform on AWS, and 2.1.304 switched it to the `ant` CLI.